Three weeks into a rollout, a training coordinator at a publishing house is discouraged. Most editors only ask the new assistant questions, and no department has anything elaborate running. He wonders whether the project is failing. By the standard in Anthropic's guide "Deploying Claude across your organization," it need not be. The guide's Claude Cowork maturity model has five levels, and it says that Level 0, chat Q&A, is where almost everyone is and "a perfectly fine place to be on day one." It defines the job of a deployment as getting every user one level higher than they are now and making sure the path upward is paved. Nobody needs to reach Level 4, a plugin for every department, in the first month. His target for those editors is Level 1, where Claude builds something new from their files and tools.